**Waiting rules for the agent**

Waiting begins, under async tools in Claude Managed Agents (beta), after each response that only starts scripts or that uses no tool. It ends when a script gives output, a script ends, or a message arrives, and it can end when a call becomes an MCP Task. Messages come from you or from inside the session: a subagent's reply, a follow-up from the primary thread, or the notice that a workflow run ended. The agent continues immediately if a script fails to start or a response that starts scripts is cut off.